The Canvas API is the SDK-rendered video path in the Zoom Video SDK for Windows. Calling `GetVideoCanvas()` on an `IZoomVideoSDKUser` returns an `IZoomVideoSDKCanvas`, and `subscribeWithView(HWND, aspect, resolution)` then has the SDK render directly to your window. The Zoom plugin's singleton hierarchy guide lists the pros as best quality, no CPU overhead and automatic scaling, and recommends this path for standard video conferencing UI.

```cpp
IZoomVideoSDKCanvas* canvas = user->GetVideoCanvas();
canvas->subscribeWithView(hwnd, aspect, resolution);
```